**Q: To measure dropped thinking blocks for our eval, I was going to turn on `drop_block` in our production Claude API request code. Good plan?**

No. For eval measurement, `drop_block` goes in the eval runner's configuration and never in production code. On models with preserved thinking, such as Claude Fable 5.1, this setting makes the API drop reasoning invalidated by an edit to earlier turns instead of failing the request.

The three-arm validation protocol uses it in two runs: Arm 2, with your harness unchanged, and Arm 3, with your harness after its fixes. Arm 1 is the existing eval score and involves no new run. In Arm 2, have the eval runner set `drop_block` and record `input_transformations` for each response, so that drops can be joined to each conversation's score and token usage.